An engineering consultancy generates its plugin's reference folders from a project tree that nests client, site, building, floor and more. A local check counts 11 folders and passes, yet the upload returns `400`.

The Plugins API for Claude Enterprise organizations limits path depth in plugin and version uploads to 12 levels. That count includes the file name and any top-level folder wrapping the archive. Eleven folders, one file name and a wrapper make 13 levels, one over. Path length is capped at 472 characters, with the wrapping folder counted again, and a single file name at 255 characters.

The consultancy can zip the contents at the root, which removes the wrapper's level and characters, or flatten the tree. Its local check should measure each path exactly as it appears in the archive.